**Updating plugin marketplaces while the Claude Code binary stays pinned**

An operator of a self-hosted environment, a Claude Code feature in public beta for Team and Enterprise plans, may want plugin marketplaces to keep updating automatically while the binary on the runner remains at its pinned version. No CLI flag does this. The runner allows it when its environment contains the variable `FORCE_AUTOUPDATE_PLUGINS` with the value `1`:

```bash
export FORCE_AUTOUPDATE_PLUGINS=1
```